A community radio station builds playlists with an agent on Claude Fable 5.2 and wants a one-turn instruction after each catalog search. The developer plans to attach the album cover to it, mark it for prompt caching, and have it last until the DJ types again.

The Claude API's turn-scoped system message (beta `mid-conversation-system-clear-at-2026-08-21`) supplies the instruction:

```json
{"role": "system", "clear_at": "next_user_message", "content": "Skip tracks longer than six minutes."}
```

All three plans need adjusting. The message carries `text` content only, so the cover cannot go in it. It takes no `cache_control` marker, so the cache breakpoint goes on the user turn before it. A user message holding only `tool_result` blocks counts as the next user message, so the next search result clears the instruction before the DJ speaks. On Sonnet 5.5, such a reminder should not be sent after every tool result.